**Precedence of `Agents` bindings in Claude Code**

The `Agents` keybinding context (v2.1.257 or later) takes priority while Claude Code's agent view, opened with `claude agents`, is on screen. For any key that `Agents` binds, Claude Code uses that binding and ignores a `Chat` or `Global` binding on the same key. Ctrl+S shows the effect: by default it triggers `chat:stash`, but in agent view it runs `agents:switchView` and switches the session grouping between state and directory.